Tenants of an apartment building use a maintenance request agent on `claude-mythos-5-1`. The developer wants them to see what the agent is doing before each lookup, has set no thinking options for display, and gets only blank `thinking` blocks.

Those blocks can be progress updates, the notes Claude writes before tool calls (in beta). The thinking `display` value controls what they hold:

- `"omitted"` leaves them empty. It is the default on models that support progress updates.
- `"updates"` returns their text and requires the `thinking-display-updates-2026-08-18` beta.
- `"summarized"` returns their text, but nothing distinguishes it from reasoning.
- `"titles"` returns at most one thinking title per update block.

For tenant-facing status lines, `"updates"` fits, since every `thinking` block with text is then an update. An update block can still be empty under any value, and nothing should be shown for it.